The moderator of a birdwatching blog on Tumblr has a quiet readership and a few questions waiting from followers. She wants ideas that get people talking, and she wants replies that stay friendly without going further than she is comfortable with.

The tumblr-community-conversation skill covers both needs. It belongs to Tumblr Posts Skills - Automations.app, a plugin of 14 Agent Skills listed in the Claude marketplace. According to the listing, the skill drafts useful community prompts, discussion starters and responses to authorized Tumblr asks, with respectful boundaries. Asks are the messages that followers submit to a blog. Two details in that description matter to her: the skill is described as drafting, and the asks that it responds to are authorized ones. The prompts and discussion starters address the quiet readership, and the responses address her waiting questions.

She can add the plugin through "Add to Claude" on its claude.com listing.